Two decimal places are used for EPS and stock prices in an S&P Global earnings preview, as in "$1.47" and "$172.35". One decimal place serves most other values: revenue and market cap in billions ("$152.3B", "$562.1B"), margins with a % sign ("24.5%"), growth rates with an explicit plus or minus ("+5.2%", "-3.1%") and P/E ratios followed by 'x' ("25.3x"). Revenue stated in millions drops decimals altogether, as in "$4,521M". The Formatting Conventions of the earnings-preview-beta skill's report template set these rules.